C2SP tlog-tiles is an open specification for serving a transparency log, meaning an append-only, tamper-evident record. It serves the log as signed checkpoints (statements committing to all entries so far) plus static, cacheable tiles of hashes and entries, so clients can fetch the hashes and compute every proof themselves. Anthropic's Access Transparency log, in beta on the Compliance API, follows this format. Tooling built for the standard can parse its checkpoints, tiles, and proofs.